Two directors at a software company bring different pipeline totals to the same meeting, and it turns out that one counted early-stage opportunities while the other didn't. The roi-attribution skill in the Common Room plugin is written with this kind of disagreement in view. It states that every customer defines "pipeline", "won" and "touched by Common Room" differently, and it concludes that "The definitions are the deliverable".

In practice the skill tells Claude to do two things. Claude agrees the definitions with the user before computing anything, and Claude repeats those definitions with every number it reports. When one of the directors asks how much pipeline Common Room touched, the first step is settling what counts as pipeline and as a touch, and the figure arrives together with the definitions behind it.